**Two traces of the same task: direct calls and programmatic tool calling on the Claude API**

Consider an agent that prepares a shipping quote using five functions: look up the order, get the package weight, find the destination zone, fetch the carrier rate and apply a discount.

**Trace A: separate roundtrips.** Claude emits a `tool_use` block, and the application replies with a `tool_result` block. That exchange happens five times. All five results are now part of the conversation history and take up context.

**Trace B: programmatic tool calling.** Claude writes one code block that calls all five functions, and Anthropic's code execution sandbox runs it. The weight, zone and rate are intermediate values handled inside the sandbox. They never enter the conversation history.

**Reading the traces.** The saving in Trace B comes from prevention. Context editing, another Claude Platform feature, works at a later point: it deletes old `tool_result` blocks that have already been added to the history. Applied to Trace A, it would trim the five results after they had served their purpose.

**When Trace B is worth considering.** The signal is repetition. If transcripts show the same chain of small tool calls over and over, and the chain could run as a single script or batch, programmatic tool calling is the candidate.

**When it misses the target.** Programmatic tool calling is one of four approaches, alongside tool search, prompt caching and context editing, and each addresses a different source of context pressure. An agent whose tokens go mostly to tool definitions needs an approach aimed at definitions. Locate the tokens first, then pick the matching approach.